A busy deal lawyer finds the bracketed markers in his drafts distracting and asks Claude to turn them off so that memos read cleanly.

Before doing so, Claude is to explain what he would give up. The `/corporate-legal:customize` skill, in the corporate-legal plugin of Anthropic's claude-for-legal repository, has a guardrail headed "Flag guardrail degradation." It names three markers as load-bearing: the `[review]` flag, source attribution tags on retrieved documents, and `[verify]` tags on cited authorities. The instruction is to "explain the trade-off before removing" any of them. This fits how the plugin's README describes its output: every output is a draft for attorney review, and citations are tagged by source so a lawyer knows which came from a research tool and which need checking.